**We deleted a group. What do its former members get now?**

*Reorganizing our role-based access control groups in Claude Enterprise. The old Design group had its own installation setting on several organization-owned plugins.*

Deleting the group removes its settings from every plugin, so each former member's value comes from whatever remains.

A plugin can hold one organization-wide setting and one setting per group. A member who still belongs to one or more groups holding a setting for that plugin gets the most permissive of those values, ranked `required`, `auto_install`, `available`, `not_available`, in place of the organization-wide value. A member in no such group gets the organization-wide value. If that value is `not_available`, the plugin is hidden from them.